Three questions give a fast read on a Zoom Meeting SDK integration for Android. Do initialization and authentication succeed before the app tries to join or start? Does joining or starting complete once on the target platform, with no stale state? Do the audio, video and share controls respond to the expected events? These are the quick probes of the Meeting SDK Android 5-Minute Preflight Runbook in the partner-built Zoom plugin for Claude.